Node.js 20.3.0 is the minimum version for following the Zoom plugin's RTMS SDK Quickstart, which is part of the anthropics/knowledge-work-plugins repository, and the quickstart recommends running Node.js 24 LTS. With a suitable runtime in place, one npm command adds two packages: `express` and the official SDK for receiving Zoom RTMS media, `@zoom/rtms`.

```bash
npm install @zoom/rtms express
```